An IT administrator at an architecture firm is sketching which budget caps apply where. Project teams use Claude in Slack channels, and a few partners talk to Claude in small group DMs. He wants to know what stops each kind of conversation from spending too much.

In Claude Tag, both kinds bill to the organization's usage balance, and both sit under the spend limit, the monthly cap on how much of that balance Claude Tag can use. The second cap differs. Channel work is also capped by any per-channel limits that have been set. Group DM work is also capped by the **Default spend limit**, which applies to each group DM. For the project channels he looks at per-channel limits, and for the partners' group DMs he looks at the **Default spend limit**.